Every morning, a grants specialist opens Claude Desktop and gets the same small window asking to apply settings. She has started clicking through it without reading. In Claude for Government, the right habit is to look at the Gateway base URL shown in that prompt and select **Allow** only when the address is on her agency's Claude for Government host.

Her IT team can end the repeated prompt for everyone. The bootstrap address is the value that points Claude Desktop at Claude for Government instead of claude.ai. When administrators deliver that address machine-wide, the prompt stops appearing at each launch across the whole fleet of devices.